A wilderness first-aid trainer app quizzes guides through long emergency scenarios, with backup models enabled through server-side `fallbacks` on the Claude API. The developer wants to know what to send after a backup model has written a reply.

The app uses message threads, the Messages API beta (header `message-threads-2026-08-12`) that stores a conversation so that later requests carry only new messages. A thread keeps one model. When `usage.iterations` in a response includes a `fallback_message` entry, the API doesn't store that response, so there is nothing to continue from.

Check each response for the entry. When it appears, send a new create request with `"thread": {"type": "create"}`, plus `system`, `tools` and the whole conversation from your own copy, including the fallback's response and the guide's next message. Keep the server-side fallback beta header on that request. The SDK's thread helper takes these steps for you.